# Recipe: One C# File That Talks to Both Claude Endpoints

**Problem.** A gateway class built on Anthropic's official C# SDK sends ordinary requests through `client.Messages.*` and a few others through `client.Beta.Messages.*`. The first path expects types from `Anthropic.Models.Messages`, the second expects types from `Anthropic.Models.Beta.Messages`, and some names exist in both.

**Which names collide.** `MessageCreateParams` is declared once in each namespace. `Speed` also appears on both sides, as a non-beta type and as a beta-endpoint equivalent.

**Solution.** Import the non-beta namespace normally and reach the beta types through C# aliases:

```csharp
using Anthropic.Models.Messages;
using BetaCreateParams = Anthropic.Models.Beta.Messages.MessageCreateParams;
using BetaSideSpeed = Anthropic.Models.Beta.Messages.Speed;
using BetaMessage = Anthropic.Models.Beta.Messages.BetaMessage;
```

`BetaCreateParams` and `BetaSideSpeed` are local alias names chosen for this file, and they are not SDK identifiers.

**How it reads afterward.**

- A bare `MessageCreateParams` or `Speed` means the non-beta type and goes to `client.Messages.*`.
- `Model`, `ContentBlock`, `TextBlock`, `UserMessageParam` and `AssistantMessageParam` resolve through the same plain import, because `Anthropic.Models.Messages` defines them.
- `BetaCreateParams` marks a request bound for `client.Beta.Messages.*`.

**Extending it.** When the gateway needs `BetaRequestMcpServerUrlDefinition`, add another alias, since that type shares a namespace with `BetaMessage`. Shared beta constants are a different case: they are one level higher, so the file needs `using Anthropic.Models.Beta;` for them.

**Check before committing.** For every request object, find the call that receives it. A call on `client.Messages` needs the non-beta `MessageCreateParams`, and a call on `client.Beta.Messages` needs the beta one, whatever the alias is named.